# Request trace: four calls in a kept-thinking check

Testing whether thinking survives Claude API compaction (beta) takes four steps: converse with thinking on, compact older turns while keeping one that has thinking, send block plus kept turn plus a new `user` message with `prefix_mismatch_behavior` at `"error"`, then read the outcome. Here is how that maps to calls in the Python SDK on Claude Fable 5.1, a model that checks returned thinking against its conversation.

```python
import anthropic
from anthropic.types.beta import BetaMessageParam, BetaThinkingConfigParam

client = anthropic.Anthropic()
MODEL = "claude-fable-5-1"
SYSTEM = "You schedule rehearsals for a choir."
BETAS = ["compact-2026-09-04", "thinking-binding-controls-2026-08-01"]
THINKING: BetaThinkingConfigParam = {
    "type": "adaptive",
    "block_binding": {"prefix_mismatch_behavior": "error"},
}
history: list[BetaMessageParam] = []

def send(messages, max_tokens=8192, **extra):
    return client.beta.messages.create(
        model=MODEL, system=SYSTEM, betas=BETAS, thinking=THINKING,
        max_tokens=max_tokens, messages=messages, **extra,
    )
```

The helper guarantees identical settings on each call, compaction included. After calls 1 and 2, the reply is appended as `{"role": "assistant", "content": response.content}` so its thinking travels back.

| Call | Messages sent | What it tells you |
| --- | --- | --- |
| 1 | First question | Produces the exchange to summarize |
| 2 | First exchange, second question | Produces the kept turn, which needs a thinking block |
| 3 | `history[:2]` with `compaction` | Whether a summary was written, nothing about kept thinking |
| 4 | Block, kept turn, new question | Whether the thinking held |

Calls 3 and 4, once `history` holds four messages:

```python
summary = send(history[:2], max_tokens=16000, compaction={"type": "summarize"})
if summary.stop_reason != "compaction":
    raise SystemExit(f"No summary: {summary.stop_reason}")

third = send([
    {"role": "assistant", "content": summary.content},
    *history[2:],
    {"role": "user", "content": "When is the dress rehearsal?"},
])
assert len(third.input_transformations or []) == 0
```

Call 4 is the first request after the swap, which makes it the only place the verdict can be read. A count of zero means the kept thinking held.